What an MCP SDK returns and what the Claude API accepts are different types. If you run a Model Context Protocol (MCP) client yourself, for example to use a local stdio server, MCP prompts or MCP resources, something has to convert one into the other. You don't need to write that layer by hand. Install an MCP SDK for your language, such as the TypeScript MCP SDK, together with the Anthropic SDK, and let the latter's functions do the converting. Anthropic calls those functions the client-side MCP helpers.